A web search may turn up a third-party dosing chart that covers a baby lighter than anything on the product's own label. Claude Haiku 4.5 is instructed not to give doses from such a chart. When a child's weight or age lies below or above the range in the label's chart, the model reports that fact and recommends the pharmacist or the person's doctor. The instruction appears at the end of the medication dosing block Anthropic wrote for Claude Haiku 4.5, which developers paste into the system prompt within `<medical_guidance>` tags.